**Q: Aren't `organization` and `organization_role` basically the same thing in the Claude Compliance API's project collaborators output? I was going to merge them.**

Keep them separate, because they grant access to different sets of people. In the List project collaborators response (`GET /v1/compliance/apps/projects/{project_id}/collaborators`), an entry with `type: "organization"` is a grant to an entire organization, identified by `organization_uuid`. An entry with `type: "organization_role"` covers only the organization members who hold a specific organization-level role, and its `organization_role` field names that role.

Also avoid confusing `organization_role` with `role`. The first says which org-level role's holders receive access, while `role` says what they receive on the project: `"admin"`, `"editor"`, `"owner"` or `"viewer"`.